**Q: We're on Claude Enterprise and want our endpoint to start vetting uploads in claude.ai. Where's the switch, and who on our team has to flip it?**

An Owner does it. The Owner goes to Organization settings > Data and privacy > Inference hooks and turns on Check files. That setting enables file checks for Inference hooks, which Anthropic announced in beta on December 4, 2026, and which are off by default. With Check files on, your organization's endpoint can allow or deny files uploaded in chats and classic projects in claude.ai before Claude stores them.